**`tool_removal` (beta) on Claude Sonnet 5.6**

`tool_removal` names the block that takes a tool away from Claude Sonnet 5.6 while a conversation is under way. The feature is in beta. It is the recommended alternative to omitting the tool from later Messages API requests, an approach with two drawbacks. Omitting the tool counts as an edit to earlier turns. In addition, Claude Sonnet 5.6 might continue to call the missing tool even in cases where the edit produces no error.